**Two gates in front of the Claude Console**

A person who wants the Claude Console for Claude Models on Google Cloud (Anthropic managed) can be stopped at two separate points, each configured in a different place.

The first gate is Google Cloud IAM. Signing in to the Anthropic organization by email address isn't possible with this offering, so the way in is the **Open Claude Console** button on the Claude page of the Google Cloud console. Among the three predefined roles, only `roles/claude.admin` (Claude Admin) on the project passes this gate. That role allows everything `roles/claude.user` does, plus the permissions checked on the Anthropic organization. Those relate to organization-level routes, which act on the whole organization and not on a single workspace.

The second gate belongs to the Google Workspace or Cloud Identity administrator, because Google regards the Claude Console as a third-party app. The relevant setting is **Unconfigured third-party apps**, found in the Google Admin console at **Security > Access and data control > API controls > Settings**. With any value other than **Allow users to access any third-party apps**, Google can block people where it would otherwise show a consent screen, and they can't use the Claude Console until the administrator allows it. An administrator who restricts Google services might have to allow it as well.

Opening the second gate requires the **Service Settings** privilege. Under **API controls**, the administrator clicks **Manage App Access**, then **Configure new app** under **Configured apps**, and searches for this client ID:

```text
713353885684-ipfv4m15r2hpjl35kb76napu1lghk3mc.apps.googleusercontent.com
```

After clicking the app in the results, they choose a **Scope** and an **Access to Google data** option, review the settings and click **Finish**. Up to 24 hours can pass before the change takes effect.